Moving a self-hosted Claude Managed Agents deployment from `store.backend: memory` to `store.backend: postgres` changes which keys limit turns. The cap on sessions running a turn at once (default `64`, or unlimited at `0`) is `limits.max_active_sessions`, and it is for `memory` only. On `postgres`, the per-server turn ceiling is `scheduler.max_concurrent_turns` (default `128`). The frequency with which a server that has an open turn slot looks in the database for work is `scheduler.claim_poll_interval`, which defaults to `1s` and can't go below `50ms`.